**Q: Claude Desktop browser: I answered the local network prompt. Where's that saved?**

It is saved in the menu of the built-in browser, in a setting named Local network access. The setting is per-site, which means Claude Desktop's browser keeps your choice for the particular site that asked. That choice comes from the question the browser puts to you the first time an HTTPS site tries to reach an app on your computer or a device on your network. Whichever way you decided, the answer stays in that site's Local network access setting.